`constraint_violations` is the intake form field, in the claude-for-manufacturing plugin's RFQ-to-quote chain, that travels alongside the bid recommendation it informed. It records the outcome of the manufacturability check, which asks whether the job can be built as specified. That check deliberately runs before the recommendation, so an unbuildable job is caught at intake rather than after someone has priced it. The intake form contract keeps this ordering visible by carrying both fields on one form, as in this abridged part of its worked example:

```yaml
recommendation: bid
constraint_violations:
  - constraint: "true position on 3-axis milling"
    requested: "0.0005 in"
    plant_capability: "0.002 in demonstrated"
    source: "## Plant context, site Fairview capability"
```